**Replay: a fresh create request that contains the result**

Replay means sending a whole conversation again, from your own copy, to start a new message thread on the Claude Messages API (beta). Use it when a continue request carrying an async tool result returns 404 `thread_not_found`, and include that result in the messages. A create request accepts every result that a request without `thread` accepts. The replacement thread is still able to expire.

```python
# Python SDK, after thread_not_found
reply = client.beta.messages.create(
    model="claude-opus-5-6", max_tokens=16000,
    system=SYSTEM, tools=tools,
    messages=history + new_messages,  # new_messages holds the result
    thread={"type": "create"},
    betas=["message-threads-2026-08-12"],
)
```